**Ultrareview in Claude Code**

Ultrareview is Claude Code's deep, multi-agent code review. It runs as a cloud session on Anthropic's infrastructure. When you start it, Claude Code launches a fleet of reviewer agents in a cloud sandbox, and those agents find and verify bugs in your branch or pull request before you merge.

```text
/code-review ultra
```

Ultrareview is a research preview. The feature itself, its pricing and its availability may all change based on feedback.